**`"thinking": null` and other default cases in `fallbacks`**

`thinking` set to `null` on a Claude Messages API `fallbacks` entry makes the attempt use the thinking `type` that the fallback model uses when a request leaves out `thinking`. With the `server-side-fallback-2026-07-01` beta header, an entry that omits the field gets the same result if the request sets no `thinking` or the model doesn't support the request's type. The exception is an unsupported `between_tools`, which becomes `disabled` where the model supports it. The request's `thinking.display` still applies where the model allows it.

```json
{
  "fallbacks": [{"model": "<substitute model>", "thinking": null}]
}
```